`.claude-science` is the folder in the home folder where the standalone Claude Science app keeps work, unless the user chose another location. The app shows the location in Settings > Storage > Data location. A location chosen in Settings also appears in `.claude-science/config.toml`, on the line that starts with:

```
data_dir =
```

With a custom location, `.claude-science` may still have an **orgs** folder with earlier projects. Add work to Claude from both locations, one at a time, and don't delete the folder.